The Gusto plugin for Claude, which connects Claude to a user's Gusto account, has four tools whose names concern payroll and time tracking:

- `list_payrolls`
- `run_payroll`
- `record_time`
- `list_time_records`

The first two deal with payrolls and the last two with time. Although `run_payroll` appears in the plugin's tool list on the Claude marketplace, the same listing limits running payroll in Claude to eligible customers.